**Q: Saved an environment variable for my Code sessions in Claude Desktop. Session starts without it. Others come through. Explanation?**

The missing variable may be one that affects how Claude Code loads. Claude Desktop v6.28899.2 (2026-11-19) changed Code sessions to start without environment variables that can change how Claude Code loads, even if you had saved them. To confirm, open the environment editor. With that release, the editor named any such variables that you had saved and said where to move them. If your variable is named there, move it to the place that the editor gives.